Students on a programming tutor watch Claude write small demos that the app executes through its `run_code` tool. Whatever a demo prints comes back as a tool result, so a URL Claude put in the code becomes fetchable. The developer wants to close that path without disqualifying links from other app tools.

In the Claude API's web fetch tool, `url_sources` controls where fetchable URLs may come from. An `"except"` filter on `client_tool_results` removes just the named tool:

```json
{
  "tools": [
    {
      "type": "web_fetch_20260318",
      "name": "web_fetch",
      "url_sources": {
        "client_tool_results": {
          "type": "except",
          "tools": [{ "type": "tool_reference", "name": "run_code" }]
        }
      }
    },
    {
      "name": "run_code",
      "description": "Run Python code and return its output",
      "input_schema": {
        "type": "object",
        "properties": { "code": { "type": "string" } },
        "required": ["code"]
      }
    }
  ]
}
```

One gap remains: other client-side tools can also return text Claude wrote, for example in an error message that quotes it. Setting `client_tool_results` to `{"type": "none"}` excludes them all. The parameter also works with `web_fetch_20250910`, `web_fetch_20260209` and `web_fetch_20260309`.